`inputSchema` on an event type in the Model Context Protocol (MCP) Events extension is a JSON Schema defining valid subscription arguments, paired with `arguments` just as on tools. SEP-3415 (created 2026-10-05, protocol revision `2026-07-28` and later) permits filters that narrow the event stream, transforms that modify payloads, and other server-defined configuration. Here `from` filters and `redact_pii` transforms:

```jsonc
"inputSchema": {
  "type": "object",
  "properties": {
    "from": { "type": "string", "description": "Glob pattern for sender address" },
    "redact_pii": { "type": "boolean", "default": false, "description": "Strip PII from event payloads" },
  },
}
```